**An outside allow or deny ahead of Claude**

When a user's prompt pauses while a server chosen by their organization rules on it, and Claude handles it only after an answer returns, the mechanism at work is the verdict round trip of Inference hooks. The answer takes one of two values, allow or deny. Its effect depends on settings: in **Shadow mode** a deny blocks nothing, while in the enforcing state a deny blocks the request. With **Enforce verdicts** off, the AI security server is never contacted. The feature is restricted to Claude Enterprise organizations.